**Does the quality bar shrink the list of things I test? I'm weighing many latency changes to a Claude API pipeline on an eval.**

No. In a measured latency search the quality bar determines which configurations you keep, and it never determines which ones you test. A configuration here is one combination of model, effort and thinking.

The bar is either the one the user chose or the default. Whichever applies, write it down before comparing anything, with both its number and the test for clearing it. An example test: the lower end of the interval over tasks is at or above the bar. Candidates are then measured on the eval and judged against that written test.